**Zoom Team Chat API OAuth, start to finish. What are the steps?**

There are five, as summarized in the Team Chat OAuth setup example of the partner-built Zoom plugin for Claude, in the anthropics/knowledge-work-plugins repository:

1. Redirect the user to the Zoom authorize URL.
2. Receive a `code` at your redirect URL, which is your app's callback URL.
3. Exchange that `code` for an `access_token` and a `refresh_token`.
4. Store the tokens per user.
5. Refresh the access token when it expires.

Posting a message with the user token is covered in the plugin's `send-message.md` example, and refresh strategy in `token-management.md`.